**Filters on ListMemoryVersions**

ListMemoryVersions, the Claude Managed Agents (beta) endpoint that lists a memory store's immutable per-mutation snapshots, is called with `GET /v1/memory_stores/{memory_store_id}/memory_versions`. It supports these filters:

- `memory_id`
- `operation` (values are `created`, `modified`, `deleted`)
- `session_id`
- `api_key_id`
- `created_at_gte`
- `created_at_lte`

The last two bound the creation time of the versions returned.